Tomás keeps two Claude Code terminals open, one for a web front end and one for its API, and he copies notes between them by hand. Cross-session messaging, which lets Claude Code sessions message each other, can replace the copying if his version is recent enough.

On macOS and Linux, including Linux inside WSL 2, it requires Claude Code v2.1.224 or later. On native Windows the minimum is v2.1.234. With API key authentication, messaging is limited to sessions on the same machine. On Amazon Bedrock, Claude Platform on AWS, Google Cloud (Anthropic managed), Google Cloud (Google managed), and Microsoft Foundry, it is also same-machine only, and it requires v2.1.248 or later.

Tomás works on a Mac through Microsoft Foundry, so the number that applies to him is v2.1.248, not v2.1.224. Both terminals run on one laptop, so the same-machine limit doesn't block him.